**Q: I already have an Admin API key for our organization. Can I use it to manage federation rules in the Claude API?**

No. The Claude API's federation rule endpoints, which live under `/v1/organizations/federation_rules`, do not accept Admin API keys. Each of them requires an OAuth access token that carries the `org:admin` scope. This holds for every operation in the group: creating a rule, listing rules, getting a single rule, updating it, archiving it, and adding, listing or removing the workspaces attached to a rule. Read-only calls get no exception, so even listing your rules needs the OAuth token. You can get such a token by running `ant auth login --scope org:admin` or through a workload identity federation rule.